**Q: I assumed Claude profiles came with every plan and that I'd set mine up in the phone app. Is that right?**

No on both counts. Claude profiles and usernames (the unique public @name that appears in a profile link such as claude.ai/u/your-username) are in beta on Ultra plans. Profiles aren't available in Claude Mobile, so the setup happens at claude.ai. Making a profile public has its own conditions: it requires a Pro, Max, or Ultra plan, and it isn't available in all regions. Someone on an eligible plan can therefore still find that the public setting is unavailable because of their region.